# Design note: argument formats for MCP prompts used in Claude Code

**Context.** An MCP server can offer saved messages called prompts. Each prompt may take arguments, which are values that a person types after the prompt's name in Claude Code.

**Constraint.** Claude Code splits whatever follows the prompt at each space, so a value containing a space arrives whole only when it has quotes around it. Forgetting the quotes fails silently. For a prompt with a single `day` argument, this command passes `next` and drops `Monday` with no warning:

```plaintext
/mcp__rooms__book_team_meeting next Monday
```

**Decision 1: values have no spaces.** Arguments are designed so that nobody needs to type quotes. A date is written as `2027-03-01`. Where a value takes several words, the prompt asks for them joined with hyphens, as in `design-review`.

**Decision 2: the docstring states the format.** In the MCP Python SDK, the docstring of a function marked `@mcp.prompt()` becomes the prompt's description. Claude Code shows that description next to the prompt in the list of commands that typing `/` opens, so the person can read it while choosing the prompt. Every prompt's docstring therefore explains how to write each value, with an example:

```python
"""Book the team meeting. Give the day as a date like 2027-03-01."""
```

**How the decisions fit together.** A space-free format only helps if people know to use it. A developer who sees no guidance may type `next Monday`, whereas one who has just read "a date like 2027-03-01" has a pattern to copy that survives the split intact.